`IngestRoleArn`, `ReadRoleArn`, `MaintenanceRoleArn`, `MediaErasureRoleArn`, `VerifyRoleArn`, `TranscriptsRoleArn` and `ReviewRoleArn` are the role outputs of the CloudFormation stack for a customer-held Amazon S3 bucket with Enterprise Frontier Safeguards (EFS) on Claude Platform. Each one returns the ARN of one of the stack's seven IAM roles, through which Anthropic works with the bucket. The value comes from `Fn::GetAtt` on the matching role resource:

```yaml
MediaErasureRoleArn:
  Description: The media-erasure role.
  Value:
    Fn::GetAtt: [MediaErasureRole, Arn]
```

Anthropic's published template is a review copy, and the customer runs only the file from the **Connect storage** dialog box.